**How do I filter Usage and Cost Analytics results to the default workspace? I can't find an ID for it anywhere.**

It has one. In a Claude Console organization, the default workspace carries an ordinary `wrkspc_` ID, the same kind every other workspace has. You couldn't find it because List Workspaces omits the default workspace unless you pass `include_default=true`. Repeat the call with that parameter and take the ID from the result.

From there it behaves normally in the Usage and Cost Analytics API (beta). Put it in the `workspace_ids[]` filter to report on the default workspace alone, and expect the same ID in the `workspace_id` field of that workspace's rows.